Read-only memory stores, attached with `read_only` access, are guarded against upload but not against local modification in a self-hosted Claude Managed Agents sandbox (beta). Three things are blocked: the worker's `write` and `edit` tools refuse to write under the store's directory, the worker uploads nothing from it, and the memory store endpoints reject writes made with the session's `secret` (`Secret` in C# and Go). The local copy can still be changed by commands run through the `bash` tool, and by custom tools or MCP servers served from the sandbox, which have the worker's permissions.